IDC Quanta is limited to retrieval. The Claude marketplace listing for this connector, which links Claude to IDC's research library, states that it "only retrieves entitled IDC content", meaning IDC content that the user is entitled to. The listing adds that IDC Quanta does not create, edit or delete anything in a user's account.